The `/competitive-analysis` slash command, part of the research-agent demo in Anthropic's anthropics/claude-agent-sdk-demos repository, organizes its study of a company or product with a five-part analysis framework. The command file numbers the parts in this order:

1. Company/Product Overview
2. Product/Service Analysis
3. Market Position
4. Recent Developments
5. Strategic Direction

Each part is a heading under "Analysis Framework" and has its own bullet list of topics for the agent to cover.